**When `ant apply` refuses an agent or a deployment**

A refusal to apply certain agent or deployment files can come from an outdated copy of Anthropic's `ant` CLI. `ant apply`, which creates and updates Managed Agents resources from repository files, may reject some of them on earlier releases. Run `ant --version` and compare the number with the requirement before syncing. The version needed is 2.18.0 or anything newer.